Getting a Hosted on Anthropic deployment of a Claude model that Microsoft Foundry offers under both hosting options takes a deliberate selection. The model has a single catalog entry, and the quick route, **Deploy** > **Default settings** in the new Foundry portal, configures it as Hosted on Azure. Go through **Deploy** > **Custom settings** instead, and in the **Model version** dropdown pick the entry whose label names the hosting you need.